**`fromEnv()` looks beyond API key variables**

`fromEnv()` configures an Anthropic Java SDK client from system properties or environment variables, and it can also find a credential from a CLI sign-in or from Workload Identity Federation. Setting an API key or auth token yourself is therefore optional. Having some credential is not optional: a client without one gets a 401 error from the Claude API.

```java
AnthropicClient client = AnthropicOkHttpClient.fromEnv();
```